**If Claude ends my Claude Code session, can I get around it by quitting and resuming? Is my history wiped, and what would a script see?**

Resuming doesn't lift the lock. When Claude ends a session with the EndConversation tool, Claude Code records the ending in the session's transcript, so resuming that session restores the locked state. The session's history isn't deleted.

A script gets a failure. Resuming an ended session in non-interactive mode with the `-p` flag produces an error and exits with code 1, which keeps the script from reading the ended run as a success.